Tracing each Claude API request that leaves a Python service is possible with the Anthropic Python SDK. The SDK can produce a span (a record of one traced operation) for every request it sends, suitable for forwarding to your observability platform. The condition is that the application has registered an OpenTelemetry tracer provider.